For Claude to call a function in an application, the request must say what the function is called, what it does and which inputs it accepts. Those three pieces become the keys `name`, `description` and `input_schema` of a dictionary, where `input_schema` contains `type`, `properties` and `required`. With the Anthropic Python SDK, the dictionaries are collected in a list and sent through the `tools` parameter, as the Claude Cookbook's Pydantic recipe of April 12, 2024 does. A trimmed example follows.

```python
from anthropic import Anthropic

client = Anthropic()
MODEL_NAME = "claude-opus-5-5"

save_note_tool = {
    "name": "save_note",
    "description": "A tool that saves a note with the author and metadata.",
    "input_schema": {
        "type": "object",
        "properties": {"note": {"type": "string"}},
        "required": ["note"],
    },
}
tools = [save_note_tool]
messages = [{"role": "user", "content": "Please save this note: buy milk."}]

message = client.messages.create(
    model=MODEL_NAME, max_tokens=4096, tools=tools, messages=messages
)
```